**A config reference that survives any installation**

To make a file reference in a Claude Code plugin command work wherever the plugin is installed, the author writes `@${CLAUDE_PLUGIN_ROOT}/config.json`, where `@` references a file and the variable supplies a portable path to the plugin. Spelling out one machine's location, as in `@/home/user/.claude/plugins/my-plugin/config.json`, fails to carry over to different installations. Anthropic's command-development skill in plugin-dev makes this point in the last of its four common mistakes, "Hardcoding plugin paths".